At month's end, a finance analyst at a design agency is trying to locate what the staff spent on Claude. Developers used Claude Code, account managers used Claude Desktop, and she expects a separate charge from Anthropic for the apps.

The agency uses Claude on Google Cloud (Google managed), where Google operates the Claude models, so she should look at Google Cloud's billing. Google Cloud bills the usage as Agent Platform usage. Agent Platform, formerly Vertex AI, is the part of Google Cloud in which these Claude models run.

That billing includes what people send from Claude Code or Claude Desktop when those apps are pointed at the agency's Google Cloud project. The developers' coding sessions and the account managers' desktop conversations both count as Agent Platform usage. This is also why the project must have billing turned on before setup.